Seeing a short test message across the top of Claude Desktop after sign-in proves that Claude for Government is delivering per-user settings to the app. An administrator sets it during rollout as the banner message on the tenant Config page. Other signs to look for while signed in as a provisioned test user are a reply from Claude, a model picker matching that user's seat tier, features in line with product availability, and any connectors the organization manages. A successful sign-in followed by none of those settings calls for another look at the address configured on the device.